**Magic link and integration activity types**

`magic_link_login_initiated`, `magic_link_login_succeeded` and `magic_link_login_failed` follow email-based magic link sign-ins in the Claude Compliance API activity feed (`GET /v1/compliance/activities`). The first is recorded when a user requests the sign-in email, the second when a user signs in successfully with it, and the third when the attempt fails. Two other types, `integration_user_connected` and `integration_user_disconnected`, record a user connecting to an integration and disconnecting from one.